**Q: My Claude Code plugin's `marketplace.json` entry is called one thing and its manifest says another. Which one goes in my settings?**

Use the entry name from `marketplace.json`. A plugin that you install from a marketplace carries two names, and Claude Code doesn't require them to match. The entry name is the key for installing and enabling. You write it under `enabledPlugins` as `"<name>@<marketplace>": true`, the plugin's cache directory is named after it, and `claude plugin list` prints it.

The `name` field in the plugin's manifest has a different job. It supplies the namespace for the plugin's components, and it is the value that Claude Code compares when it checks whether two plugins have conflicting names.